**Q: What are the actual commands to let the Claude Office add-in fetch skills from my storage bucket?**

Set bucket CORS once, allowing GET from `https://pivot.claude.ai`. The claude-for-msft-365-install bootstrap guide gives a version for each cloud. On S3, put this in `cors.json` and apply it:

```json
{ "CORSRules": [{ "AllowedOrigins": ["https://pivot.claude.ai"], "AllowedMethods": ["GET"], "AllowedHeaders": ["*"] }] }
```

```bash
aws s3api put-bucket-cors --bucket <name> --cors-configuration file://cors.json
```

GCS uses a different `cors.json` shape:

```json
[{"origin": ["https://pivot.claude.ai"], "method": ["GET"], "responseHeader": ["*"]}]
```

```bash
gsutil cors set cors.json gs://<bucket>
```

Azure takes a single command:

```bash
az storage cors add --services b --methods GET --origins https://pivot.claude.ai --allowed-headers '*' --account-name <name>
```

The bucket needs this even when `skills[].url` is presigned, because presigned URLs don't grant CORS.